**Managed Agents security settings reduce risk without removing it**

The security settings of Claude Managed Agents (beta), such as limited networking, vault credentials and approvals for risky actions, lower risk but do not remove it. An agent can still place data that it is allowed to read into its own reply or into tool output. For that reason, do not put data in the sandbox, where `bash` and file tools run, if that data must never leave it.